A primary school teacher has the summer off and wants to rent a house somewhere in Europe for her family, but she has not settled on a country. She already uses Claude and wonders whether it can help her look. Novasol, a plugin listed in the Claude marketplace, is made for this, and its tagline reads "Search holiday homes across Europe." According to the listing, NOVASOL helps travelers discover holiday homes, holiday apartments and vacation destinations across Europe, so it addresses both the question of where to go and the question of where to stay. She can find the plugin at claude.com/marketplace/plugins/novasol, where the page offers an "Add to Claude" link. The plugin searches self-catering holiday rentals only and does not make bookings or take payments.